Halfway through pricing a kitchen remodel, a homeowner asks a renovation estimator on Claude Opus 5.6 to switch from meters to feet. The app already sent a mid-conversation system message (a `role: "system"` entry in the Messages API `messages` array) saying to use metric, and its developer plans to overwrite it.

Leave that message alone and append a new one:

```json
{ "role": "system", "content": "Give all measurements in feet and inches from now on." }
```

Editing or removing a system message that was already sent invalidates the prompt cache from that point forward. On models with preserved thinking it also invalidates every later thinking block, and the request can get a 400 error.

For guidance covering one reply, such as "show both units this time," send it from the start with `clear_at: "next_user_message"` and never remove it. That turn-scoped form is in beta and needs the `mid-conversation-system-clear-at-2026-08-21` header.